A wrapper function in a pet-sitting app's Python tooling builds a dictionary of version and login headers and attaches it to every call that connects the team's Google Cloud bucket. It was copied from an earlier shell script.

That wrapper is unnecessary. The calls set up customer-owned storage for Enterprise Frontier Safeguards (EFS, in beta), which keeps Sealed Safety Data in the customer's own bucket. On these Admin API requests, the Anthropic Python SDK sends both the credential and the `anthropic-version` header itself, as do the other SDKs and the `ant` CLI. The developer only sets `ANTHROPIC_AUTH_TOKEN` to an `org:admin` access token and unsets `ANTHROPIC_API_KEY`.

One header still needs attention. `anthropic-beta: efs-2026-10-01` is added automatically on External Storage requests, but workspace requests that set `inference_data_privacy` need `efs-2026-10-01` passed to the SDK by hand.